Badges beside each reply in a publishing house's conversation browser show which Claude model wrote it. Where the value is empty, the developer copies it from the nearest reply, which ends up crediting a model for text that no model is known to have produced.

In the Compliance API's local session transcripts (Claude Enterprise, sessions on users' machines), `model` names the serving model, such as `claude-opus-5-6`, only on assistant turns captured from the Claude API. It is `null` on `user` messages. It is also `null` on any assistant message whose `provenance` field, which records exceptions in how content was captured, is set. History asserted by the client and markers generated by the endpoint were not produced by a model, and for unavailable content the serving model is unknown. The browser should drop the fill-in logic and omit the badge whenever `model` is `null`.